# Serving both text-only hosts and UI hosts from one tool

Some MCP hosts show only text, while others render an MCP App, the interactive UI a server can place in a Claude conversation. A tool with an MCP App covers both by returning two things at once. The JavaScript quickstart's `roll_dice` handler gives text-only hosts a one-line summary of the roll and gives the UI an object of numbers to draw dice from. The summary goes in `content`, and the object goes in `structuredContent`.

```js
async ({ sides, count }) => {
  const rolls = Array.from({ length: count }, () => 1 + Math.floor(Math.random() * sides));
  const total = rolls.reduce((a, b) => a + b, 0);
  return {
    content: [{ type: 'text', text: `Rolled ${count}d${sides}: [${rolls.join(', ')}] total=${total}` }], // text-only hosts read this
    structuredContent: { sides, count, rolls, total }, // the UI reads this
  };
}
```